**Q: Help! I updated a Managed Agents memory on Amazon Bedrock, got a 200, and the response says `"content": null`. Did I just wipe my data?**

A null there doesn't mean that the memory was emptied. The Update a Memory endpoint in the beta Managed Agents memory store API on Amazon Bedrock returns a `BetaManagedAgentsMemory` object, which represents a text document at a path inside a memory store. Its `content` field is `null` whenever the response uses `view=basic`, and `basic` is the default view for update operations.

To see the text in the update response, add the `view` query parameter:

```
POST /anthropic/v1/memory_stores/{memory_store_id}/memories/{memory_id}?view=full
```

Even in the `basic` view, `content_size_bytes` and `content_sha256` are set, so you can use them to see whether the content changed.